Suppose a hosted HTTP server for the Model Context Protocol (MCP) is up, you've increased the startup limit, and Claude Code still times out while connecting to it. Check which Claude Code version is installed. Releases earlier than v2.1.299 had some connections to running HTTP servers time out at startup, and the remedy on those releases is updating Claude Code. Raising the limit further won't help in that case, because those timeouts happened regardless of the `MCP_TIMEOUT` environment variable.